**Q: When I made my Claude project I wrote a long description saying what it's for and what tone I want. Claude reads that, right?**

It doesn't. Claude has no access to the name or the description that you give a project when you create it, so guidance written there won't reach your chats.

Move that text to a place Claude does use. For tone and behavior, click "Set project instructions," write how you'd like Claude to behave and respond, and click "Save instructions." Those instructions apply to all chats within the project. For background material, upload documents, text files or code snippets to the project knowledge base on the right side of the project's main page, and Claude will use them as context in the project's chats.